A merchandising planner who has never written a line of code wants to ask the company's data a question, read the answer, and follow up as she would with a colleague.

Snowflake's Cortex Analyst, into which Snowflake integrated Claude, is aimed at this. Anthropic's case study on Snowflake lists what it enables customers to do. They can obtain real-time insights from both structured and unstructured data. They can convert natural language queries to SQL, the language databases are queried in, on complex databases. They also get enterprise-scale conversational analytics with built-in governance controls. For the planner, the conversion step matters most: her everyday question becomes the SQL query. The case study words the benefit cautiously, saying that for business users this could open up possibilities for data exploration without technical barriers.